**Letting the owner choose the transaction**

Deciding which order a customer's message concerns is left to the business owner whenever several PayPal transactions match that customer. Claude is not to select the latest one automatically. It shows every match, for example USD 49.00 on 2026-03-14 and USD 129.00 on 2026-04-01, both with the status Completed, and asks "Which one is this about?" No draft is written until the owner's confirmation arrives. This pause is prescribed by ticket-deflector, a skill in Anthropic's small-business plugin in the anthropics/knowledge-work-plugins repository.